**Q: My reverse proxy sits in front of an MCP server. If it rejects a request over bad headers, does it have to produce a JSON-RPC error body too?**

It does not. SEP-2243, the MCP proposal created 2026-02-04 on HTTP headers for the Streamable HTTP transport, treats network intermediaries (proxies, load balancers and similar) differently from servers. An intermediary MUST return an appropriate HTTP error status, for example `400 Bad Request`, for a header validation failure, but it is not required to return a JSON-RPC error response. MCP servers carry the stricter duty: they MUST return a JSON-RPC error with code `-32001` (`HeaderMismatch`).

SEP-2243 is Final and preserved as a historical record. The current MCP specification is the authority on present requirements.